**A colleague told me that images downloaded through Claude's Compliance API always lose their metadata and come out as JPEGs. Is that still true for newer uploads?**

Not for images created on or after December 15, 2026 (UTC). For those, `GET /v1/compliance/apps/chats/files/{claude_file_id}/content` delivers the original file in its own format, and any embedded metadata, such as location or Content Credentials, stays in it. One exception applies: if the original of such an image is unavailable, the download is usually a JPEG copy, which may be resized and carries none of that metadata. Your colleague's description does usually fit image files created before that date.